The `configs-targeting` skill belongs to the LaunchDarkly plugin for Claude. It configures config targeting rules, which control which variations of a config serve to different users. Its description lists four things the skill can enable: percentage rollouts, attribute-based rules, segment targeting, and guarded rollouts.